**Pointing a Jira issue at an outside web page**

When a Jira Cloud issue should reference a page outside Jira, the request describes that page as an `object` with `url`, `title`, `summary` and an `icon` holding `url16x16`. According to the jira plugin in Anthropic's claude-tag-plugins repository, this is posted to `/rest/api/3/issue/{keyOrId}/remotelink`, where a `GET` lists the existing ones. Appending `/{id}` to that path allows `GET`, `PUT` or `DELETE` on an individual entry. Jira calls these external web links remote links.

```
{"object":{"url","title","summary","icon":{"url16x16"}}}
```